The find-and-fix loop is Anthropic's six-step sequence for securing source code with models, set out in "Using LLMs to secure source code" (May 27, 2026):

1. Threat model: decide what counts as a vulnerability before scanning.
2. Sandbox: build an environment to isolate agents and prove exploits.
3. Discovery: have models look for vulnerabilities in the code.
4. Verification: independently confirm which findings are actually exploitable.
5. Triage: deduplicate findings, assign severity and prioritize fixes.
6. Patching: apply the fix, confirm the vulnerability is nullified and search for variants.